The client-side MCP helpers in the Anthropic SDK convert a Model Context Protocol (MCP) server's tools into the runnable tools that a Claude Managed Agents (beta) self-hosted sandbox worker accepts. To use them, install an MCP SDK alongside the Anthropic SDK. The commands for Python, TypeScript and Go are:

```bash
# Python
pip install "anthropic[mcp]" "mcp>=1.24"
# TypeScript
npm install @modelcontextprotocol/sdk
# Go
go get github.com/modelcontextprotocol/go-sdk
```